The AWS guide to Claude Managed Agents, at `https://docs.aws.amazon.com/bedrock/latest/userguide/claude-managed-agents-bedrock.html`, carries the integration details for the beta on Amazon Bedrock. It walks through setting up the AWS account, the IAM roles and the sandbox where built-in tools run. It lists permissions for the role that signs requests and for the role a session runs as. It also links to the REST API reference, which serves developers who aren't using an SDK.